The computer use and browser use client toolsets may be declared together in one Claude Messages API request, with one entry each:

```json
[
  { "type": "computer_toolset_20260801" },
  { "type": "browser_toolset_20260801" }
]
```

A second entry of the same toolset is rejected with an `invalid_request_error`. So is another tool named `computer` alongside the computer toolset, or another tool named `browser` alongside the browser toolset.